`dashboard:read:admin` is a Zoom classic OAuth scope described as "View Dashboard data". The classic-scopes reference in the partner-built Zoom plugin for Claude (anthropics/knowledge-work-plugins) associates it with List meetings and List webinars, meeting and webinar details and participants, participant QoS (quality of service) and QoS summaries, and meeting quality scores. It also covers sharing/recording details, post-meeting and post-webinar feedback, client feedback, client meeting satisfaction, client versions, chat metrics, CRC port usage, and Zoom Rooms details and issues.